While drafting for one client, a commercial litigator remembers handling a similar argument for a different client last year. She wonders whether Claude will look into that other file by itself, and what controls this.

The `matter-workspace` skill in Anthropic's `litigation-legal` plugin gives each client or engagement its own workspace, and it states a rule about crossing between them: the skill never reads across matters unless `Cross-matter context` is `on` in the practice-level CLAUDE.md. That file is the practice profile, kept at `~/.claude/plugins/config/claude-for-legal/litigation-legal/CLAUDE.md`.

So the answer depends on one setting that she can open and read. If `Cross-matter context` is not `on`, the skill says it does not read across to last year's matter. The rule follows the skill's purpose, which is that context from one matter must not leak into another.